# File by file: how the Archil EDGAR demo defines, launches and runs its agent

The Archil EDGAR demo in the anthropics/claude-quickstarts repository profiles companies and people from SEC filings. Its definitions and scripts connect through the files below.

**`agents/edgar-analyst.md`** defines the analyst. Frontmatter holds the configuration, and the prose below is the system prompt, which describes the tables. The agent pins the toolset served by `ant beta:worker run`:

```yaml
tools: [{type: agent_toolset_20260401}]
```

**`environments/self-hosted.yaml`** defines the self-hosted environment. `ant apply` reads this file and the agent file, presents a plan, and creates the two resources on approval.

**`claude-lock.json`** records what those files turned into. Because of it, a second `ant apply` after an edit yields a new version of the existing agent. The repository ignores the file, given that every reader creates separate resources, but the README advises committing it in a project of your own.

**`fanout.sh`** depends on the lock file too: it opens one session per argument, a company or a person, on the recorded agent and environment.

**`start.sh`** launches the pollers and streams each sandbox's log.

**`sandboxes.py`** offers three helpers over the Archil Python SDK. One creates a sandbox, one stops and deletes it, and one runs a command to completion over the process API, a websocket that carries stdout and stderr during the run and reattaches if the link drops. The file also holds the bootstrap script that installs `ant` and `archil`, which takes about 30s on the stock `python:3.13` image. Archil's client comes through an install script pinned by `ARCHIL_CLIENT_VERSION`, and the README says to vendor the binary for production.

**`reports/<session>/report.md`** is the output on the disk, readable wherever the disk is mounted. A five-line summary closes the session itself.